**Do I have to add up daily results myself to get a monthly total per user?**

*My plan was to call the user activity endpoint once per day and sum every column.*

You don't need to. On the Claude API's List User Activity endpoint (`GET /v1/organizations/analytics/users`, Claude Enterprise plan, `read:analytics` scope), `starting_date` turns on rollup mode: one row per entity, aggregated over the whole range. It is an inclusive UTC date in YYYY-MM-DD format, no earlier than 2026-01-01, and it replaces `date`.

```
GET /v1/organizations/analytics/users?starting_date=2026-02-01&ending_date=2026-03-01
```

Rollup sums addable counters across days, but never sums a distinct count where that could double-count. Such a value is recomputed exactly over the window, approximate with typical error under 2%, null, or, for creation-event counts, an exact per-day sum. Each field's description says which applies.